How many requests an application can send to the Claude API depends on its usage tier. A project that is just beginning works within entry-level limits, called the Start tier. A growing application gets increased limits in the Build tier, and production workloads get the highest standard limits in the Scale tier. No standard tier sits above Scale, so a customer who needs more has to contact the Anthropic sales team.